The seating-chart agent at a wedding-planning app only needs to shuffle guest lists stored as local files. Its developer kept the Claude Managed Agents configuration as short as possible, then noticed in a test run that the agent had looked up the venue online.

The short entry explains it. `agent_toolset_20260401` is the set of prebuilt Claude Agent tools, and a bare `{ "type": "agent_toolset_20260401" }` enables all eight of them, including `web_search` and `web_fetch`. Leaving the web tools unmentioned does not leave them off. They have to be named in `configs`, the list of per-tool overrides, and disabled there:

```json
{
  "type": "agent_toolset_20260401",
  "configs": [
    { "name": "web_fetch", "enabled": false },
    { "name": "web_search", "enabled": false }
  ]
}
```

With this entry, the seating agent keeps `bash`, `read`, `write`, `edit`, `glob` and `grep`, and loses the two web tools.